`service_tier`, `max_tokens`, `metadata` and `stop_sequences` all remain valid Messages parameters in version 1.x of the `anthropic` Python SDK. They make good substitutes in a pass-through test, one that checks an argument reaches the Claude API request. Where such a test existed only for `temperature`, `top_p` or `top_k`, which 1.x removed from its signatures, it can assert on one of these four and stay in the suite.

```python
# Call under test, 0.x
client.messages.create(..., temperature=0.2)

# Call under test, 1.x
client.messages.create(..., stop_sequences=["END"])
```